Some organizations already run tooling that obtains a Microsoft Foundry credential, and they can reuse it with Claude Desktop on 3P (third-party). The requirement is an executable that writes the credential to stdout at runtime. Whether users end up with individual identities is decided by the kind of credential that the executable obtains. Such an executable is called a credential helper, and its configuration key is `inferenceCredentialHelper`.